An operations engineer supports a warehouse inventory assistant whose Claude data is encrypted with a key from the company's Azure vault. She wants to look back at how Anthropic used that key last week, but she finds no record at all.

The likely cause is missing vault logging. With customer-managed encryption keys (CMEK) on Azure Key Vault, the audit trail depends on a diagnostic setting on the vault for the `AuditEvent` log category. Without that setting, Anthropic's key operations leave no audit trail.

The fix is to add a diagnostic setting to the vault that covers `AuditEvent`. This setting is one of the Azure prerequisites for CMEK on Claude Platform and Claude Enterprise, so teams starting fresh should put it in place before creating the key and granting Anthropic access.